A strategy consultant has two benchmarking projects this month, one on an industrial parts maker and one on a drug developer. He wonders what each peer comparison should show beyond revenue, margins and the usual multiples.

The `/comps` command in Anthropic's anthropics/financial-services repository, which builds a comparable company analysis, names extra metrics for both industries. For Manufacturing companies it adds Asset Turnover and CapEx/Revenue, which is capital expenditure relative to revenue. For Healthcare companies it adds R&D/Revenue, which is research and development spending relative to revenue, and Pipeline Value. The parts maker's analysis gets the first pair and the drug developer's gets the second, each in addition to the standard operating metrics and valuation multiples.